Claude Sonnet 5.6 has six example use cases on Claude Platform: bug fixes, targeted code generation, data analysis, content creation, visual understanding, and agentic tool use. Claude Haiku 5.5 has four: real-time applications, high-volume intelligent processing, subagent tasks, and cost-sensitive deployments that need strong reasoning. Claude Sonnet 5.6 is matched to well-scoped work needing speed and capability, and Claude Haiku 5.5 to the lowest latency and price.